**Replay rule for sent `role: "system"` messages**

A mid-conversation `role: "system"` message, whether a reminder or any other instruction, is persisted with the Claude API transcript once sent and replayed unchanged on later requests. Sub-agent transcripts follow the same rule. Three operations count as edits: rewording the message, rebuilding it from current state, and deleting it. On models with preserved thinking, such as Claude Fable 5.2 and Sonnet 5.5+, an edit invalidates every `thinking` block after it, so that reasoning is dropped (`drop_block`) or the request fails (`error`).